**Q: Auditing client features before an upgrade. When did the C# client get multipart uploads, stream aggregation and handlers?**

The Anthropic C# SDK client gained these across three releases:

- Version 12.1.0 (2026-01-06) added multipart form data support, along with `EnvironmentUrl`.
- Version 12.5.0 (2026-02-12) added streaming aggregators and enabled the upload endpoint.
- Version 12.25.0 (2026-06-05) added first class handler support.

For your audit, multipart form data support and the upload endpoint count as separate items: the first arrived in January, and the endpoint was enabled about five weeks later in 12.5.0. To have everything on this list, target 12.25.0 or later. Version 12.26.0 shares the 2026-06-05 date, but handler support first appeared in 12.25.0.